**I opened a draft from the litigation-legal plugin's brief-section-drafter skill and it's full of bracketed notes. What do they mean, and can I leave them in?**

Those are the three inline markers that the skill, from Anthropic's claude-for-legal repository, tells Claude to use liberally:

- `[VERIFY: specific factual assertion]` marks a fact not confirmed against the record.
- `[UNCERTAIN: specific legal proposition]` marks a point of law not confirmed against current authority.
- `[CITE NEEDED: specific cite — fact/rule believed but cite not yet pinned]` marks a fact or rule believed true that still lacks its citation.

Their purpose is to make the verification step explicit. You need to resolve them, because the skill states that "A draft with unresolved markers is not final."